# Troubleshooting: an agent does not pick up an Agent Skill

**Symptom.** You have written an Agent Skill, a folder whose `SKILL.md` file tells an AI agent how to perform a task. The instructions are thorough, but when you give the agent that task, it works without them.

**Background.** An agent does not read the whole of every skill when it starts. In the first loading stage, called discovery, it takes in only the name and description of each available skill at startup, which is just enough to tell when a skill might be relevant. The second stage, activation, occurs when a task matches a skill's description. Only then does the agent read the full `SKILL.md` instructions into context.

**Check 1: the minimum metadata is present.** `SKILL.md` contains both metadata and instructions, and the metadata needs `name` and `description` at the least. These two values are what the agent loads during discovery.

**Check 2: the description covers the task.** Activation depends on a match between the task and the description. Suppose a skill for formatting presentations has a description that says only "Team helper". A request to format slides has little to match in those words. A description such as "Formats presentations in the team's slide style" names the task directly.

**Check 3: the purpose is not stated only in the instructions.** Text in the instruction part of `SKILL.md` is not in context before activation. If the sole statement of what the skill is for appears there, the agent has not seen it when the task arrives. State the purpose in `description`.